**There are so many cost knobs in Claude Enterprise that I've lost the thread. How do they fit together, and do I have to dictate which model everyone uses?**

Think of three jobs. Spend limits (organization, group, individual, and pooled group budgets) decide where usage pauses. Model settings (Default model, Model access, effort level, and Efficient mode) change how quickly members get to those limits, because they shape how many tokens a task uses. Spend limit increase requests give members who have reached a limit a way to keep going, by asking an admin for more.

You don't have to dictate the model. Some organizations set model choice centrally, and others leave it with members as part of learning to work well with Claude. The Claude Enterprise controls support either approach.